**Does "self-hosted" in Claude Managed Agents mean I have to run the agent's reasoning loop myself?**

No. With `config.type: "self_hosted"`, Anthropic's orchestration layer still drives the agent loop. What you take over is tool execution: bash commands, file operations and code run in a container on infrastructure you control. The files in that container and the sandbox's outgoing network traffic therefore stay in your environment.

Two things still involve Anthropic. Each tool call's inputs and outputs pass through Anthropic's control plane, since the model has to see results to continue. The `web_search` and `web_fetch` tools also run on Anthropic's servers regardless of environment type.